**Glossary: file terms on self-hosted Claude Managed Agents**

These terms belong to the Files API on a self-hosted server, where it is in preview. Code is for the Python SDK.

**Upload.** An image or document that a client sends to the server. The procedure matches the hosted service's, except that the client adds the `self-hosted-files-2026-12-09` beta. Clients can't download their uploads.

**Output.** A file that an agent writes under `/mnt/session/outputs`, which clients can download.

**File event.** A session event about files, such as `session.files_synced`. File events are in preview and subject to change, and a request for them needs `self-hosted-files-2026-12-09` in the `anthropic-beta` header. Because the SDK has no type for `session.files_synced`, Python code passes event types as strings in a plain list.

**`session.error`.** The event type to list when checking whether the server failed to store any outputs.

**`scope_id`.** The argument that takes a session ID when listing that session's files. The result also contains the client's own uploads.

**`downloadable`.** The file attribute that separates what can be fetched from what can't:

```python
betas = ["managed-agents-2026-04-01", "self-hosted-files-2026-12-09"]
for file in client.beta.files.list(scope_id=session_id, betas=betas):
    if file.downloadable:
        print(file.id, file.filename)
```

**Download sequence.** The order of work that retrieves all of an agent's files once its turn has ended. First, wait for `session.files_synced`. Second, list `session.error` events. Third, list the files and download them. Each request carries both betas shown in the code.